**Q: Checking my memory: the font prompt in Anthropic's long-horizon coding agent demo has Claude pick a single main typeface and pull it from Google Fonts, correct?**

Yes. In `prompts/FRONTEND_AESTHETICS_GUIDE.md`, part of the archived repository `anthropics/riv2025-long-horizon-coding-agent-demo`, the `<use_interesting_fonts>` block ends with two instructions: "Choose one distinctive typeface as the primary voice, and design the app from there. Load fonts using Google Fonts." The typeface therefore comes first, and the rest of the app's design is built outward from it. Google Fonts is the loading method the guide specifies. The same block wants that typeface to suit the design context and to avoid generic options such as Inter, Roboto and Arial.